An employment paralegal installs a legal plugin a colleague recommended, starts its setup, and wonders whether it covers her kind of work at all. The privacy-legal plugin, from the GitHub repository anthropics/claude-for-legal, settles that first. Its cold-start-interview skill tells Claude to show a "fork-first" preamble of 3-4 short lines, no longer, before asking anything else.

The preamble says `privacy-legal` is for people who run the privacy program: privacy impact assessments (PIAs), data processing agreement (DPA) reviews, data subject access request (DSAR) responses and regulatory gap analysis. Anyone in another area, like this paralegal, is pointed to:

```
/legal-builder-hub:related-skills-surfacer
```

The preamble then asks whether the user wants the quick or the full setup, and the skill has Claude wait for that pick before showing anything more.